**When too few tests survive a language migration**

Sometimes a repository has too little test coverage through its public surface to compare old code with migrated code. In that case Anthropic's Claude Code Migration Kit inserts extra work after the feasibility gate and before Step 1 of its six-step process. The feasibility report sketches parity scenarios to be checked against the old code, and its verdict lists "build the judge first" as a required task. Those scenarios seed the prompt that does the job, `prompts/00b-judge-setup.md`.